**Question:** How much does Claude actually know about my spaces once the Valuecase App is connected, and what does that get me?

**Answer:** The Valuecase App's listing on the Claude marketplace claims that Claude "gets full context on your spaces", meaning the digital sales rooms and onboarding spaces in your Valuecase workspace. The connection is made by Valuecase MCP. From that context, the listing draws three benefits: you can review engagement, check progress, and keep customer-facing workflows moving from one place. In practice, the listing presents the conversation with Claude as somewhere to monitor spaces as well as create and manage them.